**Bringing an existing RBAC Group membership under Terraform**

A User who already belongs to an RBAC (role-based access control) Group can have that membership imported into Terraform through the Anthropic Terraform provider, which is in public beta. Two IDs identify the membership, the group's and the User's, joined by a slash in that order as `<rbac_group_id>/<user_id>`. Passing that string to `terraform import` along with a resource address records the membership as an `anthropic_beta_rbac_group_member` resource:

```shell
terraform import anthropic_beta_rbac_group_member.example_beta_rbac_group_member '<rbac_group_id>/<user_id>'
```